You may want a newer model right away even though your self-hosted Claude Managed Agents server can't read the provider's model list, whether that provider is the Claude API (`anthropic`) or Amazon Bedrock (`bedrock`). The server can use the model without the list once you add a model entry to its settings and restart. One risk comes with this route: the model can pick up the default effort level of an earlier model unless the entry sets `effort_default`.